**Telling that the agent's turn has finished**

To know whether the agent has finished its turn, check the final line of output. In Claude Managed Agents (beta, header `managed-agents-2026-04-01`), the Python tutorial program for async tools starts a slow deploy, asks for a release note in the meantime, and watches the event stream for the session to go idle. An idle event has the type `session.status_idle` and carries a stop reason. A stop reason of `end_turn` marks the completed turn, so the program's closing output reads:

```text
Session idle: end_turn
```